During a live escape-room session, a hint assistant exchanges dozens of quick messages with players, and each call uploads everything said so far. The developer wonders whether the server could hold the chat so that he sends only the newest line.

Message threads, a beta feature of the Claude API, do this. The Messages API is stateless by default and needs the full history in every request. With a thread, the API keeps the conversation and each later request carries only the new messages.

A thread isn't storage to rely on. It is best-effort and short-lived: plan for expiry 5 minutes after the last response that the API stored, and the API deletes every thread no more than 1 hour after its last use. The app therefore keeps its own copy of the conversation, ready to send in full and start a new thread after a 404 error with `thread_not_found`.